Docker Compose installs of an MCP tunnel in Claude Enterprise print their certificate authority (CA) fingerprint from `data/ca.crt`. Run the command in the install's deployment directory, and if you added hosts, run it on the first host:

```bash
sudo cat data/ca.crt | openssl x509 -noout -fingerprint -sha256 | cut -d= -f2 | tr -d : | tr A-F a-f
```

The output is the CA's SHA-256 fingerprint in lowercase hex. Use this form on release 3.0.0 or later; an install with your own server certificate follows a separate command instead.